Because `roles/aiplatform.user` can also run code in a Google Cloud project, the scanning job's service account gets a narrower role containing only `aiplatform.endpoints.predict`. The project must also not have `web_search` allowed by the organization policy constraint `constraints/vertexai.allowedPartnerModelFeatures`. The narrow role is created like this and then bound to the service account:

```bash
gcloud iam roles create claudeSecurityPredict --project=PROJECT_ID \
  --title="Claude Security plugin" --permissions=aiplatform.endpoints.predict --stage=GA
```

Its name is `claudeSecurityPredict`, and it is part of the Google Cloud setup for the Claude Security Plugin's GitHub Action.